`change.md` and `change.patch` describe the edit made in one round of eval hill-climbing, the loop that modifies a Claude-powered app and reruns a fixed eval. `change.md` comes from the analyzer that proposed the edit and says what changed and why. `change.patch` is the actual diff applied to the codebase. Both go in the round's directory (`v1/`, `v2/` and so on), next to that round's own results, header and transcripts:

```
v1/
  change.md
  change.patch
  results.jsonl  summary.json  traces/<id>_rep<k>.json
```